Elena maintains a Claude Code mod for a game studio. One job is a long asset build whose progress people want to watch. Another is a helper program that expects input and answers back. Waiting for a command to exit, as `$.process.run` does, suits neither job.

The `$.process` namespace of the mods API, reached through the `$` argument of a mod's hooks, has two other methods. For the build, `spawn` streams a long-running command's output. For the helper, `open` starts a process that the mod can write to and read from:

```javascript
const { token } = await $.process.open({ argv: ['cat'] })
const output = await $.process.read({ token })
```

`open` resolves with a `token` field, and Elena passes that token to `send`, `read`, `signal`, `end`, and `close`. Teammates need Claude Code v2.1.336 or later for `$.process.open`.